**I'm trying to spot the people in my company who'd really run with AI, and I don't know where to look. How does DoorDash find them?**

DoorDash gives people the tools and watches who naturally picks them up, co-founder and CTO Andy Fang said in his Office Hours interview with Boris Cherny. He observed that the most "AI-pilled" people tend to find the work fun, and they cannot help sharing their enthusiasm with peers, for example in Slack channels. As a result, Fang said, finding champions had not been that hard, especially on the non-technical side. On the technical side, DoorDash found people who had naturally become power users.